A fitness coach has a finished three-part promo, but it looks soft on a large screen and she wants a sharper version. She made it with Claude using the QuickDesign CLI skill from the `quickdesign` plugin in the claude-plugins-community repository.

For a final video that is too low-resolution, the skill points to Topaz video upscale, documented in the card `models/topaz-video-upscale.md`. Upscaling in this skill brings 720p or 1080p output up to 1080p or 4K. Order matters: the skill treats Topaz as a post-pipeline step and runs it after concat, meaning after the separate segments have been joined into one file. For the coach, the three segments are concatenated first, and the upscale is applied to the combined video rather than to each piece along the way.